**Q: I thought Claude Code's "Instruction file not loaded" notice was only about my project's top-level files, but it popped up in the middle of a turn, with "and 3 more instruction files not loaded" at the end. What's going on?**

Subdirectories can trigger it too. When a subdirectory has its own memory file and that file can't be loaded as Claude works with files there, Claude Code shows the same `Instruction file not loaded` lines in the conversation during the turn.

The last line is a count. When more files are withheld than the lines name, Claude Code adds a final line for the rest, so `and 3 more instruction files not loaded` means three further files were withheld beyond those named. For a named file, the parenthetical gives the reason, such as `a Read deny rule covers it`.